Customer-owned storage setup for Amazon S3, done in the Claude Console, gives a workspace's Sealed Safety Data a bucket in your cloud account under the Enterprise Frontier Safeguards beta. It has four steps:

1. Update your cloud organization's policies so that select external accounts are allowed access.
2. Create the bucket and its encryption key.
3. Create the roles that give Anthropic access to the bucket.
4. Connect the bucket in the Claude Console and test the setup.

After a passing test, you can use the bucket in a workspace.